Leaving a service uncoded is preferred to guessing at its code. If a service pulled from the clinical documentation finds no match in the code lookup results, and Claude also lacks the confidence to propose a code for it, the service is dropped from the output. This rule closes Step 3 of the procedure-coding skill, which assigns CPT and HCPCS Level II codes and is published in Anthropic's anthropics/healthcare repository on GitHub.